**Looking up a single service account in a workspace**

Reading the membership of one particular service account, rather than a workspace's whole list, takes a GET request that adds `{service_account_id}` after the `service_accounts` segment of the path.

```
GET /v1/organizations/workspaces/{workspace_id}/service_accounts/{service_account_id}
```

An Admin API key is not an accepted credential for this lookup; it needs an OAuth access token granted the `org:admin` scope. In the Claude API, the lookup is named Get Service Account Workspace Member.